**The parent-settings filter in Claude Code**

The parent-settings filter checks the settings that a launching app, such as Claude Desktop, passes to Claude Code against an allowlist of restrictive keys. The filter isn't purely restrictive, since some keys on the allowlist can grant access. Permission allow rules and sandbox allowlists from the host take effect unless the administrator sets the `allowManaged*Only` locks. Deny and ask rules in the administrator's policy hold with or without the locks, because Claude Code evaluates them ahead of any allow rule.